UIFlow 2.0, the firmware that the m5-onboard skill flashes onto M5Stack ESP32 devices, prints asyncio diagnostics while it waits at the pairing screen. The skill, part of Anthropic's cwc-makers plugin, calls this output the idle heap-debug loop and lists it among its critical gotchas. It says the loop is normal and should not be interpreted as a hang.